`POST /v1/organizations/ip_allowlist` returns the saved list, but traffic may not reflect it yet. A change made with this beta Claude Admin API endpoint, whether an addition or a removal, can need up to 15 minutes to reach traffic, and some connections in Claude Enterprise take longer. Following a change, watch applications for 403 responses and add any address that was missed.